A sync worker at a medical device distributor treats every claude.ai chat it sees again as edited, then tries to download the text and uploads once more. For some chats it retrieves nothing and queues pointless retries.

Those chats were deleted by their users. When someone deletes a chat in claude.ai, its message content, attached files, tool-generated files and artifacts are deleted along with it, except for the documented content that remains after a delete. The Compliance API for Claude Enterprise keeps listing the chat, now with `deleted_at` populated.

The worker should check that field first. If `deleted_at` is `null`, it proceeds to Get chat messages. If the field holds a value, there is no content left to fetch, and the worker records a deletion instead of an update.